**Fast redraws are merged, fast clicks are dropped**

Claude Code handles rapid activity in a mod's interface in two ways. Clicks beyond two per second are discarded by the app, which is the limit on `ui.pointer`. Redraw requests that arrive too quickly are coalesced. The normal redraw rate is 10 per second, and three terminal areas (the hint line under the prompt, the expanded band, and the visible pane) get 30. The JavaScript call under that throttle is:

```js
$.ui.invalidate('ui.render')
```